Beekeepers upload hive weights to a Go app, and Claude runs code that plots the season. The developer already holds a list of IDs for the files that the run produced, but has been asking Claude to repeat the contents as text in order to save them.

The Anthropic Go SDK fetches a file generated by code execution directly. Call `client.Files.Download(ctx, id, anthropic.FileDownloadParams{})` with a `FileID` taken from a code execution result block. The return value is an `*http.Response`, so the bytes are in `file.Body`. Copy that body to a destination, here a local file opened with `os.Create`, and call `file.Body.Close()` once the copy is done.

```go
for _, id := range fileIDs {
    file, err := client.Files.Download(ctx, id, anthropic.FileDownloadParams{})
    if err != nil {
        log.Fatal(err)
    }
    out, err := os.Create(id)
    if err != nil {
        log.Fatal(err)
    }
    if _, err := io.Copy(out, file.Body); err != nil {
        log.Fatal(err)
    }
    file.Body.Close()
    if err := out.Close(); err != nil {
        log.Fatal(err)
    }
}
```